Among the Anthropic-defined tools on the Claude API, the advisor tool is a beta, server-side one. Server-side means that it runs on the server instead of in the developer's code. An application that declares it has no `tool_result` round-trip to handle for this tool. The request names an advisor model, which must be >= the top-level executor model; invalid pairs return 400.